**Release channel in the admin console and other configurations**

The **Release channel** setting for Claude Desktop lives in the admin console: open **Organization settings**, go to the **Telemetry & updates** page, and set it there. It corresponds to the `releaseChannel` key, whose values are `stable` and `staggered`. A deployment with no bootstrap server and no admin console, such as one using an MDM (mobile device management) profile that sets the inference provider, puts `releaseChannel` with the rest of that configuration. A device with an MDM profile that sets only app-behavior keys takes the key in that profile instead.